# The Escape key in Claude's artifact panel

In the panel where Claude shows an artifact beside a conversation, Escape moves outward one step per press. An open menu or pop-up closes first. Further presses step outward until focus, the place where the next key press goes, reaches the artifact panel. With focus on the panel itself, Escape closes the panel. On one of the header's buttons, Escape acts on that button instead. The key is the same on Mac and Windows.

This route is also the way to the header from inside a Claude Slides deck or a Claude Design design. To reach the "Comment" button, press Escape until focus is on the panel and then Tab along the header. The button is an icon whose label reports open comments, as in "3 open comments."

Comment mode, in which the next thing chosen gets a comment, adds two layers. After a comment is posted, the first Escape closes the comment box and the second leaves comment mode, with focus returning to "Comment." Since focus is then on a header button, the way to close the panel is to press Tab until "Close."

Reading follows a similar pattern. In comment mode, Tab reaches a comment's marker, and Return (Enter on Windows) or Space opens it with focus in the reply field, where Return sends a reply. Escape closes the comment and restores focus to its marker, and another Escape exits comment mode.

Two cases differ. Legacy artifacts, identified by controls at the top of the panel to view the code, copy the content, or download it, offer no Escape route out of their content. An artifact opened on its own page from the Artifacts tab has no panel to close.